**Five mistaken assumptions about organization webhooks**

Organization webhooks, in beta on the Claude API, let Anthropic send events about your organization to a URL that you register. These assumptions lead to failed requests or missed information.

**"Everything can be set up in the Claude Console."** The Console handles endpoints for some event types. The Admin API manages them under `/v1/organizations/webhooks`.

**"An endpoint gets every event."** It gets the types named in `enabled_events`, set at creation or update. You might choose encryption key events (your key management service keeps refusing a customer-managed key, or the key recovers) or customer-owned storage events (a bucket fails or again passes Anthropic's daily check). User profile events, about restrictions and bans, can be listed, but their delivery isn't live.

**"The `org:admin` scope is always enough."** A token with that scope can't make a single management request if it is scoped to a workspace other than the organization's default one. An Admin API key can make them all. Personal and service account keys scoped to the organization are accepted too.

**"A developer can replace the signing secret."** For personal keys, service account keys and the remaining `org:admin` tokens, the organization role governs. `developer` permits listing and getting endpoints. Replacing a secret, like creating, updating or deleting an endpoint, requires `admin`.

**"Registering brings past events along."** An enforcement action that opened before registration, or before Anthropic turned on delivery for the organization, never triggers `user_profile.enforcement_action_opened`. It remains on the profile, so list profiles with `enforcement_status[]=restricted` and `enforcement_status[]=banned`. Continue until `next_page` is `null`, since a page with fewer than `limit` profiles, or none, isn't necessarily the last.